**I'm a supervisor and I don't know our burden rate. I can say so during Claude for Manufacturing onboarding and fill it in later, right?**

Right. The plugin's `onboarding` skill expects to hear "I'd have to ask" throughout the commercial rates questions and treats it as a complete answer. Claude is told to record a marked placeholder together with its assumption, and to add the item to the gaps list, the record of what setup is still missing. That entry names the rate and never shows its value. Once you have the real number, you can supply it with a request along the lines of the skill's example, "update our labour rate". The rate then becomes confirmed and drops off the gaps list.